Priya runs operations at a small architecture firm and has been asked to write her first reusable instructions for Claude. She wants to know whether other people have already found shapes that work before she starts from a blank file.

Chapter 06, "Patterns and troubleshooting," of Anthropic's "The Complete Guide to Building Skills for Claude" names five patterns for skills, the folders built around a SKILL.md file that teach Claude a workflow: sequential workflow orchestration, multi-MCP coordination, iterative refinement, context-aware tool selection, and domain-specific intelligence. An MCP is the connection through which Claude calls a service's tools.

Anthropic says these patterns emerged from skills created by early adopters and internal teams. It describes them as "common approaches we've seen work well, not prescriptive templates," so Priya can match her job to each pattern's "Use when" line and adapt the closest fit.